# Anatomy of a webhook delivery in the MCP Events Extension

SEP-3415, the Model Context Protocol (MCP) Events Extension, was created on 2026-10-05 and has Final status. It records the design as accepted, and the current MCP specification governs any later changes. Webhook is one of its three delivery modes. After a client registers a callback URL with `events/subscribe`, the server sends each event to that URL as a JSON POST when the event occurs:

```
POST https://proxy.example.com/hooks/client123
Content-Type: application/json
webhook-id: msg_2KWPBgLlAfxdpx2AI54pPJ85f4W
webhook-timestamp: 1739980800
webhook-signature: v1,<base64 HMAC-SHA256(secret, "msg_2KWPBgLlAfxdpx2AI54pPJ85f4W.1739980800." + body)>
X-MCP-Subscription-Id: sub_a3f1c8e2b0d49f7e

{
  "eventId": "evt_789",
  "name": "incident.created",
  "timestamp": "2026-02-19T16:00:00Z",
  "data": {
    "incidentId": "INC-1234",
    "title": "Database connection pool exhausted",
    "severity": "P1"
  },
  "cursor": "cursor_xyz"
}
```

The body has five fields: `eventId`, `name`, `timestamp`, `data` and `cursor`.

The three headers that begin with `webhook-` come from the Standard Webhooks signature scheme. The signed string is the `webhook-id`, a dot, the `webhook-timestamp`, another dot, and then the body. The server computes an HMAC-SHA256 over that string with the subscription's secret, encodes it in base64 and puts `v1,` in front.

`X-MCP-Subscription-Id` is specific to MCP. It holds the subscription `id`, and because it travels in a header, a receiver that serves many subscriptions can pick the right secret without parsing the body first.

Three identifiers appear in the request, and each names something different. `webhook-id` names the delivered message, `X-MCP-Subscription-Id` names the subscription, and `eventId` names the upstream event. One upstream event can match two subscriptions. If `evt_789` arrives once on each, the receiver has two deliveries and processes both. For that reason, a receiver that deduplicates on `eventId` MUST do so per subscription, pairing the value with `X-MCP-Subscription-Id`.